A small robotics startup runs Claude Code on Anthropic Console accounts that authenticate with an API key. For months, a chat plugin delivered messages into engineers' sessions. Then Hana, the new platform lead, rolled out organization-wide settings for an unrelated reason, and the messages stopped.

The rollout itself explains it. Plugins that push messages into a session rely on Claude Code's channels. Console accounts using an API key have channels allowed by default, but once the organization deploys managed settings, Claude Code blocks channels on those accounts as well until the key `channelsEnabled` is `true`.

Hana fixes it by adding the key to `managed-settings.json`:

```json
{
  "channelsEnabled": true
}
```

Engineers can't repair this from their user or project settings, because `channelsEnabled` is a managed-only key. Setting it to `false` behaves just like leaving it unset.